**I'd rather manage history myself than use server-side compaction. What are the rules?**

Pruning the conversation in your own client is a valid alternative to server-side context editing or compaction on the Claude API, provided that you cut at natural boundaries in the loop. It carries two costs.

First, the prompt cache breaks from the edit onward, as it does with any edit to the context. Second, on models that run the preserved-thinking check, a client-side edit of earlier turns also invalidates the thinking that comes later in the conversation. Because of that second effect, the prune has to be gated on those models instead of running unconditionally. Anthropic's Preserved thinking page governs which history edits are valid. If your loops are short, or the pruned content is still needed, don't prune at all.